The crm-autopilot skill, from Anthropic's Small Business plugin, honors a partial approval in its cleanup example. Offered four proposed items, the user answers: "Yes to all except 4 — leave close date alone, she might be optimistic." Item 4 is the close-date change. The skill logs the email and meeting, updates `hs_next_step`, and creates the new contact, but it does not update `closedate`, the HubSpot close-date property.